**One manual, many questions**

A support tool might send Claude the same product manual in PDF form with each new customer question. Embedding it as base64 puts the encoded document into every request. Uploading it and pointing to it by ID avoids that encoding overhead and keeps request payloads small. The feature for this is the Files API, whose `file_id` goes into a `document` block of a Messages API request. It does not work with Amazon Bedrock or Google-managed Claude Models on Google Cloud, which take only base64 PDFs, and on Microsoft Foundry it requires a Hosted on Anthropic deployment.